**I heard the Claude Rearview Roadmap Review in October 2026 was supposed to have a live demo and time for audience questions. Is that right?**

Yes. The format that Anthropic announced for "Claude Rearview Roadmap Review: October 2026," listed for Oct 22, 2026, had both. One launch was to get a full demo, given live and showing how that launch works end to end. The session also included 15 minutes of open Q&A, within a time slot running from 2:00 to 2:45 PM PT. Only a single launch was slated for the full demo.